**Q: Releasing a hold with claude-for-legal's `/legal-hold --release`: inputs and outputs?**

The litigation-legal plugin's legal-hold skill takes three inputs. The first is confirmation of release authority, usually the signer or the general counsel. The second is the release date. The third is a retention instruction saying what happens to the held material, such as returning to normal retention, continuing to preserve for a defined period, or transferring to archive.

It drafts a formal one-paragraph notice as `legal-hold-release.docx` in the matter's folder. The template reads: "The litigation hold issued [date] regarding [matter] is released effective [date]. Normal retention resumes." The skill also adds an entry to the matter's `history.md` and sets the release date in the matter log, `_log.yaml`:

```yaml
released: [YYYY-MM-DD]
```